Lena is writing a SIEM rule that should fire whenever Claude Code is stopped from running a tool, and she especially wants to count how often her team's guard scripts do the stopping.

Claude Code's `tool_decision` OpenTelemetry event is the one to query. It shows whether a tool call was allowed or denied and where the decision came from, such as configuration, a hook, or the user. The key attributes are `decision`, `source`, `classifier_verdict`, `permission_mode`, and `tool_name`. With `OTEL_LOG_TOOL_DETAILS=1` set, `tool_parameters` is available as well.

Her guard scripts are hooks, so for those she filters `tool_decision` events where `decision` is `"reject"` and `source` is `"hook"`. On those events, `tool_use_id` is a key attribute alongside `decision` and `source`.